An MCP server that no `mcp_toolset` points to is rejected when a Claude Managed Agents agent is updated. The check looks at the `tools` that the agent ends up with, so each listed server needs a matching reference there. Two more limits apply to the list: 20 servers at most, and no repeated names. These rules govern `mcp_servers` in the beta Update Agent call (`POST /v1/agents/{agent_id}`), a field that overwrites the previous list in full and is emptied with `[]` or `null`.